**Cleaning up the PKCE verifier once Zoom tokens are saved**

Once Zoom has returned tokens, the server example in the Zoom plugin's guide to PKCE (Proof Key for Code Exchange) clears the secret it kept in the session. The order matters to how the example reads: `access_token` and `refresh_token` are taken from the response and saved first, and cleanup follows. If the exchange fails instead, the user gets an HTTP 500 response reading "Token exchange failed". In this callback example, kept in Anthropic's knowledge-work-plugins repository, the cleanup statement is `delete req.session.pkce_verifier`.

```javascript
await saveTokens({ access_token, refresh_token });

// Clean up verifier
delete req.session.pkce_verifier;
```